**I want to check a downloaded artifact against its metadata in the Claude Compliance API. My understanding is that the `md5` value corresponds to what the content endpoint gives me. Correct?**

That is correct. In the `ArtifactRetrieveResponse` object, `md5` is a string containing the MD5 hash of the artifact content, computed over the UTF-8 encoded content and written in lowercase hex. It matches the `content` field returned by the sibling endpoint:

```
GET /v1/compliance/apps/artifacts/{artifact_version_id}/content
```

To compare the two, encode the `content` value as UTF-8, compute its MD5, and express the result as lowercase hexadecimal.